A finance analyst wants to know how many people in each department used Claude in March. She has been adding up daily headcounts, so someone active on twenty days counts twenty times.

The field she needs is `distinct_user_count` from the Claude API's beta List User Activity endpoint, available on a Claude Enterprise plan with an API key that has the `read:analytics` scope. It gives the number of distinct active users a row represents. It is set only for grouped rollups (`group_by[]`) and is null on per-user rows. In date-range mode, enabled by `starting_date`, it is recomputed as an exact distinct count of the group's active members over the window, never a sum of per-day values.

```bash
curl -G https://api.anthropic.com/v1/organizations/analytics/users \
    --data-urlencode 'group_by[]=rbac_group_id' \
    -d starting_date=2026-03-01 -d ending_date=2026-04-01 \
    -H "Authorization: Bearer $ANTHROPIC_API_KEY"
```

A user counts in every RBAC group they held, so groups can sum above organization totals.